**Checking format and syntax when Claude generates code, JSON, or regex**

When a prompt asks Claude for code, a JSON document, or a regular expression, an evaluation of that prompt benefits from confirming that each response arrives in the right format and is syntactically valid. A check written in code can supply that confirmation as an added layer of validation on top of the rest of the evaluation. This approach is called code-based grading.